After a jump in Claude traffic, the operations lead at a logistics company asks who caused it. The developer maintains a hand-edited table that maps callers to owners, and it is out of date.

The `actor` dimension of the Usage and Cost Analytics API (beta) records who each request is attributed to. An actor can be a user, a service account, or a federated cloud identity, meaning an AWS or Google Cloud principal for organizations that reach Claude through their cloud platform. When none of these stands behind a request, the API key itself is the actor. Grouped rows carry `actor` as an object whose `type` names the kind. Usage traceable to no identity shows `actor: null`, so reporting code must handle that value.

In the Python SDK:

```python
client = anthropic.Anthropic()

rows = client.beta.organization.analytics.usage.list(
    starting_at="2026-09-01T00:00:00Z",
    ending_at="2026-09-08T00:00:00Z",
    group_by=["actor"],
)
```